Preventing abuse, checking that Claude is used in line with Anthropic's terms, and showing people the features offered in their region all draw on knowing a user's country or region. Anthropic infers that coarse-grained location from IP address and other signals. Because this protects Anthropic's users and business, there is no way to disable it; on commercial products like Claude for Work it is the mandatory security and anti-abuse use of location.